An office manager at a furniture workshop has been asked to find a charting add-on for Claude. Before adding anything, she wants to know whether anyone has checked who the developer is, since the name Pagespool is new to her.

The Claude marketplace listing for Graph Maker, Pagespool's plugin for turning numbers into graphs, answers this in a field called "Developer tier." For Graph Maker the tier shown is Verified. The listing explains the term in one sentence: "Verified plugins come from developers whose identity Anthropic has verified." The label therefore tells her that Anthropic has verified the identity of Pagespool as the plugin's developer.

She can confirm this herself at https://claude.com/marketplace/plugins/graph-maker, where the Verified tier appears beside the line "Made by Pagespool," together with a "Learn more" pointer for further detail.